**Q: I'm new to this. Where do I configure Workload Identity Federation for the Claude API, and do I have to write my own code to renew the tokens?**

Configuration happens in the Claude Console, where you set up two things: issuers and federation rules. Workload Identity Federation (WIF) authenticates your workloads with short-lived OIDC tokens from the identity provider you already run, and because the tokens are short-lived, they need refreshing. You don't have to write that logic yourself when you use the SDKs. They handle both token exchange and token refresh for you. The work divides this way: you define the issuers and federation rules in the Claude Console, and the SDKs take care of exchanging and refreshing tokens.